A complete form workflow in Anthropic's PDF Viewer plugin involves both filling in the fields of a PDF and adding a signature image. Two commands cover these parts. Interactive completion of form fields is handled by `/pdf-viewer:fill-form`, and placing the signature or initials image, which is not a certified digital signature, is handled by `/pdf-viewer:sign`. The suggestion to use them together appears among the tips of `/pdf-viewer:sign`.